An empty `main.go` is all that exists so far of a karaoke bar's song-suggestion kiosk. The developer has decided on Go and wants to know the minimum needed before the program can talk to Claude.

The Claude API Go SDK is the library for this, and getting it ready takes three steps. First, add the module from the terminal, including the `/v2` at the end of the path:

```bash
go get github.com/anthropics/anthropic-sdk-go/v2
```

Second, import the same path. Third, create a client, the object through which requests are sent:

```go
import (
    "github.com/anthropics/anthropic-sdk-go/v2"
)

client := anthropic.NewClient()
```

Written with no arguments, `anthropic.NewClient()` resolves credentials from the environment: `ANTHROPIC_API_KEY`, `ANTHROPIC_AUTH_TOKEN`, or an `ant auth login` profile. The kiosk can then send its first request with `client.Messages.New`.